**How is AI Fluency for Scientists organized?**

Claude Academy's AI Fluency for Scientists (beta) is divided into six sections, in this order:

1. Lay the groundwork
2. Give AI the context and goals it needs
3. Build good habits for working with AI
4. Learn to work agentically
5. Find the edge of Claude's evolving capabilities
6. Set benchmarks for the progress that matters to you

The early sections cover sharing rules, context and working habits. The later ones move on to handing over whole workflows, seeing how far AI can go today, and measuring new models against your own tasks.